Dispatch, the retired limited beta in Claude Cowork, stops doing several things when it turns off. Users can't send it messages or pair a new phone, and its notifications end. It no longer appears in Claude Desktop or on the web. In Claude Mobile, the Dispatch tab becomes read-only for users who have chat history. Past chats can be read there for now, so users should save anything they want to keep.